**Q: I get `resumption_request_changed` on resume, but I swear the values are identical. All I did was save the request and rebuild it. What is the API comparing?**

This 400 error from Resumable Messages (beta on the Claude Platform) means that something differs from what the resumption token allows. It can be a field, a beta header, the user profile, or a block. A change in key order can count as a difference, so check whether rebuilding the request reordered keys even though the values match. The same code also appears when `max_tokens` is too low.

Find the difference or raise `max_tokens`, then send the corrected request with the same token.